Yusuf sends his first research question to Claude from a notebook and watches the cell run for close to a minute. He made only one request and wonders whether it has hung.

That wait is normal with server-side tools in the Claude Messages API. Behind a single streamed call, made with `client.beta.messages.stream()` in the Python SDK, Claude can write and execute search code several times. In the demo run of the Claude Cookbook's agentic search harness (published June 25, 2026, with `MODEL = "claude-sonnet-5-5"`), a question about bank CEO tenure took 4 code-execution tool calls and 56 seconds, all within one turn that ended with `end_turn`:

```
tool_calls=4  elapsed=56s
tokens: in=130  out=3,842  cache_read=39,703
```

The 130 input tokens were the uncached input. With prompt caching on, most of the context arrived as 39,703 cache-read tokens, and the output came to 3,842 tokens.